# Onboarding brief: applying through a vendor when the company is new to Claude Platform

Some companies meet Claude only inside another firm's software, such as a coding assistant, and have never had a Claude organization of their own. Such a company can still respond when the vendor asks it to apply for zero data retention or for Enterprise Frontier Safeguards (EFS), which is in beta. The vendor supplies a link to the Verification Portal, Anthropic's site for program applications.

**Timing.** The link works for about an hour. Collect the legal, finance, cloud, product and security details first, and request a new link from the vendor only when you can sit down and apply.

**The organization.** After opening the link, create an organization and select **Company or organization**, because an individual account can't apply. Sign in with a work email address on the company's domain. If the company turns out to have a Claude organization already, sign in to that one. If it has several, choose the applying organization before opening the link. Either way, one application serves the entire company.

**Linking, then applying.** Click **Link profile**, which ties the organization to your user profile at the vendor. Next, open **Enterprise Frontier Safeguards** among the programs offered and begin. The form may ask how you're applying, and the answer is **From a platform's link**, since the portal refers to a vendor as a platform or partner.

**Cloud accounts.** Linking a cloud account during the application can prompt a question about whether it's for internal use or customer use. Confirm the answer with the people who run that account before selecting it, because a later change can take a support request.